**I set `initialPrompt` on my agent in the Claude Agent SDK, expecting it to kick off each delegation, but the subagent never seems to see it. Is this a bug?**

That's the defined behavior. The `initialPrompt` field of an `AgentDefinition` is auto-submitted as the first user turn only when the agent runs as the main thread agent. When the agent is invoked as a subagent, meaning that a parent agent spawns it through the Agent tool, the field is ignored. For standing instructions that a subagent should always have, use the required `prompt` field, which is its system prompt. A subagent that isn't a fork of the conversation receives that system prompt along with the prompt passed in the Agent tool call.